During a directory cleanup, a technician at a construction company renamed the "Estimators" group in the identity provider (IdP) to "Preconstruction". Soon afterward, everyone in that group reported being shut out of the company's Claude Enterprise organization, which provisions users through SCIM.

The rename broke the match. If a group's name in the IdP no longer matches what is configured in Claude.ai, members of that group lose access to the organization until the group mappings are updated. Any group renamed in the IdP must be re-synced at Organization settings → Organization and access → User provisioning → SCIM directory sync → Sync. Admins tidying up their groups around the migration from Standard and Premium seats to usage-based Claude Enterprise seats should run that sync whenever they change a group name.